The `nav-tieout` skill, found in the statement-auditor plugin of Anthropic's anthropics/financial-services repository, recomputes a limited partner (LP) capital account with the formula below. It starts from the prior statement's ending capital and subtracts carried interest only if the carry crystallized in the period.

```
Beginning capital (prior statement ending)
  + Contributions (capital calls paid this period)
  − Distributions (cash + in-kind)
  + Allocated net income / (loss)
      = LP% × (realized + unrealized P&L − management fee − fund expenses)
  − Carried interest allocation (if crystallized this period)
Ending capital
```